**Q: What fields should I expect on each telemetry destination when I list them with the Claude API?**

In the example response for List Telemetry Destinations (`GET /v1/organizations/telemetry_destinations`), each item in `data` has these fields:

- `id`
- `type`, with the value `"telemetry_destination"`
- `display_name`
- `endpoint_url`
- `header_names`, an array of strings
- `state`, for example `{"type": "enabled"}`
- `traces`, an object
- `workspaces`, for example `{"type": "all"}`
- `delivery_health`, an object
- `created_at` and `updated_at`, timestamps such as `"2019-12-27T18:11:19.117Z"`

Notice that `state` and `workspaces` are objects with a `type` key rather than plain strings, so your code reads `state.type` and `workspaces.type`.